According to Anthropic's "Skills explained" guide, the Model Context Protocol (MCP) connects Claude to data, while Skills, folders of instructions, scripts and resources, teach Claude what to do with that data. Getting access to a database or to Excel files in the first place is a job for MCP. Procedures such as "when querying our database, always filter by date range first" or "format Excel reports with these specific formulas" belong in a Skill. The guide recommends using both together: MCP for connectivity and Skills for procedural knowledge.